Conversation history has two rules in a Messages API migration to Claude Opus 5.6. The first applies to every starting model: when a conversation changes models, keep sending the full history. The second applies when you start from Claude Opus 5.5, 5, 4.8, 4.7, 4.6, 4.5, 4.1, Claude Sonnet 5.5, or Claude Sonnet 5: leave earlier turns unchanged, and send every thinking block back.